**The `'middleware'` option of the Claude API PHP client**

`'middleware'` is a `requestOptions:` key that registers an array of functions on the Claude API PHP client. Each function takes a `RequestInterface` and a `callable $next`, returns `$next($request)`, and declares `ResponseInterface` as its return type. Both interfaces are PSR types from `Psr\Http\Message`. The workspace middleware below adds `anthropic-workspace-id` only when the request lacks it.

```php
use Anthropic\Client;
use Psr\Http\Message\RequestInterface;
use Psr\Http\Message\ResponseInterface;

$workspaceMiddleware = function (RequestInterface $request, callable $next): ResponseInterface {
    if (!$request->hasHeader('anthropic-workspace-id')) {
        $request = $request->withHeader('anthropic-workspace-id', 'wrkspc_...');
    }

    return $next($request);
};

$client = new Client(requestOptions: ['middleware' => [$workspaceMiddleware]]);
```